A warehouse-automation firm has inherited the conveyor-control code of a company it bought. Nobody on staff wrote it, and the lead engineer would sooner read twenty false alarms than miss one real fault. Her current review prompt yields a short, tidy list that she doesn't trust to be complete.

Claude Opus 4.8 might leave out findings it judges to be below a bar that the prompt sets, so the recommended review language removes the bar and makes coverage the goal:

```text
Report every issue you find, including ones you are uncertain about or consider low-severity. Do not filter for importance or confidence at this stage - a separate verification step will do that. Your goal here is coverage: it is better to surface a finding that later gets filtered out than to silently drop a real bug.
```

Uncertain and low-severity issues now belong in the report, and the sorting happens afterward.